A product manager named Tomás had been writing his own long instructions each morning, asking Claude to sweep his inbox one day and summarize his meetings the next, rewording them every time. He wanted ready-made routines for that kind of personal planning.

The Productivity plugin for Claude Cowork covers this. It provides skills for inbox sweeps, daily rundowns, meeting prep and decision logs. The plugin ships with /start and other personal-planning skills as a starting point, and they come already structured to walk a calendar and gather context for each event. Tomás adds the plugin in Cowork and runs /start for his meeting prep instead of describing the job from scratch. If an admin manages plugins in his organization and Productivity isn't available yet, a plain week-ahead prompt still works without it.